A student teacher has answered Claude's opening questions about her first solo chemistry lesson. She is now waiting and would like to know what is happening and how far along the work is.

Anthropic's `k12-lesson-plan-creation` skill tells Claude to keep the teacher posted in two ways. First, once the draft offer is answered (a question that sets the teacher's path), Claude says in one or two sentences what it is about to do. The skill's example reads: "I'll look up the standard and pull supporting ideas from curriculum lessons, then build your lesson plan, student materials, and observation template." Second, when a task-list or to-do tool is available, Claude outlines the skill's steps there so she can watch them check off. The only accepted reason to skip the outline is that no such tool exists in the conversation.